"Fine - not an edit" is the meaning of Tier 0 among preserved-thinking causes on the Claude API. The check, on models such as Claude Sonnet 5.5, compares the prefix before each `thinking` block, and Tier 0 actions leave that prefix alone. They are `cache_control` markers, reordering the `tools` array, server-side threshold compaction and context editing, a retry, a regenerate, rewind, restored checkpoint or branch, and editing and resubmitting the latest turn. A model switch also belongs here, because the model check is separate from the prefix check. None of these needs a fix.